An event stored as 11:00 turned out to be 08:00 in Portland, where the business was located, so a brief that printed the digits as written would have made the owner late. The calendar's timestamp offsets, per-event `timeZone` field and default zone disagreed with one another. Anthropic's Small Business plugin uses this case in `shared/chain-seams.md` to show why it mattered that none of its skills had a time-zone rule, even though its briefs, invites and reminders print times.